The example `plan.md` in Claude Academy's AI-native SDLC playbook is a plan from Claude Code plan mode for a claims status panel in an insurer's customer portal. It has four headings:

```markdown
## Files that change
## Order of work
## Risks
## Proof
```

Its entries cite R1 to R4, the numbered requirements in `spec.md`, and concern 3, a risk that `spec.md` flagged. Those citations let a reviewer check the plan against the spec line by line.